**`gen_ai.usage.input_tokens` and other cache-inclusive totals**

`gen_ai.usage.input_tokens` on Claude Code's `claude_code.llm_request` OpenTelemetry span gives an input token total that includes prompt cache reads and writes. It requires Claude Code v2.1.331 or later. Two sums produce the same kind of total. On the span or the `api_request` event, add `input_tokens`, `cache_read_tokens`, and `cache_creation_tokens`. On the `claude_code.token.usage` metric, add the `"input"`, `"cacheRead"`, and `"cacheCreation"` types.